**Move Claude Science work to Claude before clearing it out**

Work from the Claude Science desktop app, which has closed, can be added to Claude at claude.ai/move-claude-science only while it still exists on the computer. A Claude account can't restore the app's folder, so files worth keeping need copying first as well. The step that ends these options also wipes projects, artifacts, conversation history, environments and settings and signs the user out. That step is deleting the data folder: `%USERPROFILE%\.claude-science` on Windows, `~/.claude-science` on macOS and Linux.